A logistics startup's apply failed with a server error while creating a Claude Platform workspace through the Anthropic Terraform provider (`anthropics/anthropic`). The engineer on call wants to rerun it and move on.

Rerunning right away is risky, because the workspace may exist without being recorded in Terraform state. If it isn't imported, the next apply can create a duplicate or fail. The recovery is to check for the object first and import it if it exists. Add an `import` block that names the resource address and the object's ID:

```hcl
import {
  to = anthropic_workspace.research
  id = "wrkspc_01AbCdEf23GhIj"
}
```

The ID here is a sample, and each resource's reference page on the Terraform Registry shows its import ID. Run `terraform plan` to check the result, then `terraform apply` to finish the import.